**Paste the pairing code** is the field on the Claude Tag setup page, `claude.ai/admin-settings/claude-tag`, where an Owner on a Team or Enterprise plan redeems the code that Claude sent in Slack in reply to `@Claude connect`. When the code is accepted, **Connected to** and the workspace name appear under the field. The Owner then clicks **Pair workspace**. Once connected, Claude usage in that Slack workspace is billed to that Claude organization.